**Block rate vanished from the Inference hooks settings page**

*It was there last week. We raised rollout to 100 and it's gone. Bug?*

That's expected: **Block rate**, meaning denials as a share of your AI security server's verdicts, is shown only while the rollout percentage is below 100.

The rest of the endpoint health area for Claude Enterprise Inference hooks (the feature that holds requests for your server's allow or deny verdict) shows:

- **Endpoint status:** Healthy, Tripped, Not enforcing, or Not configured before an endpoint is saved.
- **Failures per minute:** webhook failures averaged over the last 2 minutes.
- **Circuit breaker tripped:** when the breaker, which stops enforcement after sustained failures attributable to your server, last tripped, if it has.
- **Recent errors:** the latest individual failures.